**Q: Can I let teammates into my Cowork project, ideally some as read-only? And can I add a whole group at once?**

You can share if you're on a Team or Enterprise plan. Claude Cowork projects are shared just as projects in Claude are: give people in your organization either "Can view" or "Can edit" access. "Can view" is the one for your read-only teammates. You can change or remove anyone's access later.

Sharing with a group is in beta for Enterprise plans.

One restriction matters before you start: projects on the new version of projects (beta) can't be shared. The sharing described here applies to classic projects.